# Troubleshooting: a saved API key doesn't work in Claude Science

**Applies to:** Claude Science (beta) in Claude, on paid plans.

**Background.** For a service that requires an API key, Claude Science lets you save one, provided the site appears in **Settings > Capabilities > Credentials**. You enter it there or on the card shown under Claude's reply, never in a message. A saved key can fail in two ways, and the fixes differ.

## Symptom 1: the site refused the key

The site didn't accept the saved key. The key may have expired, or its permissions may not cover what Claude requested. Select **Replace key** and paste a new key.

## Symptom 2: Claude didn't use the key

Work through these checks:

1. **Change chats.** Open a new chat that meets all three conditions: it isn't shared, it isn't connected to your own compute (a machine you connected for running code), and it isn't in the new version of projects (beta).
2. **Check the web request setting.** **Allow plugin-listed web requests** should be on in **Settings > Capabilities**.
3. **Look at your allowed websites.** If the site is on that list in **Settings > Capabilities**, take it off.
4. **Read the status in Credentials.** When **Needs update** appears beside the site, save the key a second time.

Steps 2 and 3 aren't in a member's hands on Team and Enterprise plans. An Owner controls both the web request setting and the allowed websites there, so send those two checks to an Owner.